**Which app, and for whom? Two questions a rule should ask**

An Okta token presented for Workload Identity Federation to the Claude API should come from the expected service app and be intended for the expected recipient. The Anthropic federation rule checks both in its `match` block. To fix the recipient, copy the audience set on the Okta authorization server, `https://api.anthropic.com`, into `audience`; tokens minted for another audience are then rejected. To fix the app, enter its complete Client ID, leaving off any trailing `*`, in `subject_prefix`.